Making a new GitHub repo available to @Claude sessions takes two required steps and one optional one, according to the claude-tag-troubleshoot plugin's `config-guide` skill. The optional step, done last, lists the repo among an agent scope's default sources, the repos that new sessions clone automatically. Before that, the repo goes into the repository permissions of an identity profile in admin settings. The first step of all takes place on the repository itself, where the admin installs the Claude GitHub App.